"Something went wrong" is all a veterinary chain's admin panel says when placing an employee on a Claude Enterprise team fails. The developer wants messages that tell the manager what to do next.

The panel calls the Admin API's `POST /v1/organizations/rbac_groups/{rbac_group_id}/members` (scope `write:rbac_groups`), which adds a user to a group. Three failures deserve their own text:

| Status | Cause |
| --- | --- |
| 404 | The user is not a member of any of the enterprise's organizations. |
| 400 | The user is already in the group. |
| 400 | The group is a `scim` group, whose membership is managed in the identity provider. |

Two causes share 400, so the status code alone does not separate them. Reading the group's `source_type` first identifies a `scim` group, and the manager can be pointed to the identity provider. For someone who has not joined yet, groups are assigned through `rbac_group_ids` when creating their invite.